**Q: Whenever our OAuth tokens roll over, I assumed we'd have to make a fresh vault credential for Claude Managed Agents. True?**

You can rotate the existing credential in place. After a token refresh, call the beta method `credentials().update` in the Anthropic Java SDK with the credential's ID, and set `auth` to a `BetaManagedAgentsMcpOAuthUpdateParams` carrying the new access token, its expiry and the new refresh token.

```java
client.beta().vaults().credentials().update(credential.id(),
    CredentialUpdateParams.builder()
        .vaultId(vault.id())
        .auth(BetaManagedAgentsMcpOAuthUpdateParams.builder()
            .accessToken("xoxp-new-...")
            .expiresAt(OffsetDateTime.parse("2026-05-15T00:00:00Z"))
            .refresh(BetaManagedAgentsMcpOAuthRefreshUpdateParams.builder()
                .refreshToken("xoxe-1-new-...")
                .build())
            .build())
        .build());
```

The new refresh token is nested inside `BetaManagedAgentsMcpOAuthRefreshUpdateParams`, and the vault that holds the credential is named with `.vaultId(...)`.